While wiring Slack into a warehouse shift-scheduling bot, a Go developer has filled in the client ID for token renewal but sees no matching field beside it for the app's secret. In Claude Managed Agents, an OAuth credential for an MCP server is kept in a vault, and its `Refresh` block holds the renewal settings. The secret sits one level deeper, inside the `TokenEndpointAuth` union, and can be supplied through the `OfClientSecretPost` variant:

```go
Refresh: anthropic.BetaManagedAgentsMCPOAuthRefreshParams{
    TokenEndpoint: "https://slack.com/api/oauth.v2.access",
    ClientID:      "1234567890.0987654321",
    RefreshToken:  "xoxe-1-...",
    TokenEndpointAuth: anthropic.BetaManagedAgentsMCPOAuthRefreshParamsTokenEndpointAuthUnion{
        OfClientSecretPost: &anthropic.BetaManagedAgentsTokenEndpointAuthPostParam{
            ClientSecret: "abc123...",
        },
    },
},
```

`OfClientSecretPost` takes a pointer to `BetaManagedAgentsTokenEndpointAuthPostParam`, whose `ClientSecret` is a plain string. The whole block belongs to `BetaManagedAgentsMCPOAuthCreateParams`, which the developer passes to `client.Beta.Vaults.Credentials.New` in the Go SDK's beta namespace.